The **Add plugins** dialog in Claude for Government changed in release 2026.12.07.1 to ask before an upload removes plugins. It also began saying why it can't upload a dropped folder, or a file that changed after it was chosen. Separately, the **Plugins** card started showing when an organization has its own copy of a tenant's plugin, or its own settings for that plugin.